**Setup tokens** on the tunnel's page in claude.ai is where an Owner finishes switching a Claude Enterprise MCP tunnel to a certificate authority (CA) that setup added. The Owner revokes each setup token obtained for that install, skipping any that is already revoked. Helm installs have one more task: delete any `tunnel-setup` Secret, the Kubernetes Secret that stores the setup token. Research preview tunnels need release 3.0.0 or later for this repair.